The automatic cache breakpoint for server tools is placed by the Claude API on a server tool result, such as one from web search, web fetch or code execution, before the next iteration of the agentic loop runs. Later iterations within that request then read the growing prefix from cache instead of reprocessing it. The request must already contain at least one `cache_control` marker; without prompt caching enabled, no automatic breakpoint is added.